**Which credential should a provisioning script use to register an OTLP endpoint with the Claude API?**

On the Claude API platform, adding an OpenTelemetry destination (the record of your observability platform's OTLP endpoint and how to authenticate with it) through the Admin API takes admin credentials. You have two choices: sign in to the `ant` CLI as an admin, or send an `org:admin` token for a service account that holds the admin role.

Skip API keys for this job. A Console Admin API key is always refused for changes to telemetry destinations, despite its name, and other API keys are refused by default as well. Claude Platform on AWS and Claude Models on Google Cloud (Anthropic managed) work differently and use their own cloud credentials.